**Surviving API version and schema changes**

A schema describes the structure of the data that an API accepts and returns. When a third-party provider changes it, production integrations can break without warning. Anthropic's article "How to integrate APIs seamlessly" (October 27, 2025) recommends three defenses.

The first is the *versioned client*, which supports multiple API versions simultaneously. The second is *schema validation*, which checks data against the expected structure so that breaking changes are caught early. The third is the *adapter layer*, code that translates between old and new response formats.

The article assigns part of this work to Claude Code, Anthropic's agentic terminal tool. It is installed and launched in a project with these commands:

```
npm install -g @anthropic-ai/claude-code
claude
```

At the start of an integration, a developer describes what they are trying to build, and Claude Code generates clients with proper error handling and production-ready authentication flows, according to the article. When the provider later releases a new version, the article says Claude Code can analyze the schema differences between the API versions and generate migration code. That code maintains backward compatibility during the transition period, meaning that what worked with the old version keeps working while the move to the new one is under way. For validation, one of the article's sample testing requests is "Generate contract tests for schema validation".